**Dictating to Claude Code in Japanese or another supported language**

To have Claude Code transcribe Japanese speech, give it either the language's name or its BCP 47 code. Both `japanese` and `ja` identify the same language. There are two places to make the change: the `/config` command and the settings file itself. Claude's response language follows the same value, since both are governed by the `language` key:

```json
{
  "language": "ja"
}
```